Translation requests in a subtitle-editing tool go to Claude through a wrapper that the author wrote by hand. It shows nothing until the whole reply arrives, gives up on the first failed request, and leaves no trace of the call in the team's monitoring. The author has drafted a plan to add each missing piece.

That plan duplicates what Anthropic's client SDKs already contain. Every one of them, whether Python, TypeScript, C#, Go, Java, PHP, Ruby, or Rust (in beta), has built-in support for streaming, retries, error handling, and OpenTelemetry tracing. Each is also type-safe and offers an interface that is idiomatic for its language.

The subtitle tool is written in TypeScript, so the fix is to replace the wrapper with `@anthropic-ai/sdk`. Had it been written in Go or Java, the same four capabilities would come with that language's SDK.